**Questions developers ask when wiring secrets into a self-hosted worker**

In Claude Managed Agents, a self-hosted environment runs the agent's tools on your infrastructure through a worker, such as the SDK's `EnvironmentWorker` (Python, TypeScript and Go only). These answers cover how each secret reaches that code.

**I set the environment key on the client. Is that enough?**
Supply `ANTHROPIC_ENVIRONMENT_KEY` twice. The client takes it as `auth_token=` in Python or `authToken` in TypeScript, and `EnvironmentWorker` takes it again as `environment_key=` or `environmentKey`.

**How do I hand the webhook key to the SDK?**
Export it as `ANTHROPIC_WEBHOOK_SIGNING_KEY`. The SDK reads that variable on its own for `client.beta.webhooks.unwrap()`. The value looks like `whsec_...`, serves to verify webhook signatures, and is needed only with webhook-driven wake.

**Where do I generate `ANTHROPIC_WORK_SECRET`?**
Nowhere. Anthropic issues this `secret` for each session and places it on the work item that gets claimed.

**What does that secret allow?**
It posts events for its one session, and it reads and writes the memory stores attached to that session.

**Do I have to pass it anywhere?**
That depends on the architecture. An in-process worker takes it from the work item with no help. In the sandbox-per-session pattern, where each session gets a sandbox of its own, delivery is your job: forward `ANTHROPIC_WORK_SECRET` into that sandbox, or supply it explicitly as `work_secret=` (Python), `workSecret` (TypeScript) or `WorkSecret` (Go).

**Can I put it somewhere convenient for every sandbox to read?**
No. The secret goes only to the sandbox serving its session. Keep it out of container images, shared volumes and logs.